Three kinds of combination (a set of changes switched on together) are tested in a measured latency search on a Claude API workload. The first has every change off. The second turns on every kept change that isn't a trade, where a trade is a kept change costing quality or money. The third kind takes that second set and adds, one at a time, each trade and each "can't tell" change (one within the noise) still in play. Changes sized from the logs are not crossed into combinations.